**Q: Someone said good Claude skills have scripts in them. I can't code, so will mine be missing something?**

No. Scripts in a Claude skill are executable code files that Claude can run to handle complex operations more reliably than instructions alone, and you don't need to write them yourself. When you create a skill through conversation and describe tasks that need scripts, Claude recognizes them and creates the code automatically. If your workflow involves running calculations or cleaning data, for example, describe those steps in plain language and leave the code to Claude.